A study coordinator has three drafted parts of a trial plan but has run out of time today. She needs a single document for a stakeholder review next week.

In the clinical-trial-protocol skill from Anthropic's anthropics/healthcare GitHub repository, joining the parts is the job of Step 5. That step follows `references/05-concatenate-protocol.md` to concatenate all section files into the final protocol document, which is delivered as `waypoints/protocol_complete.md`.

She does not have to run it now. The menu shown after Step 4 includes the option "Exit and Review Later". On that choice the skill displays "✓ Protocol sections saved. You can resume with Step 5 anytime to concatenate." and exits. When she is ready for the single file, she restarts the skill, which resumes from the next incomplete step, Step 5.